# Troubleshooting: surprising errors from the Anthropic TypeScript SDK

## A cancelled request is logged as an API failure

**Symptom:** A user stops a response in a TypeScript app built on `@anthropic-ai/sdk`, and the handler for `Anthropic.APIError` records it as an outage.

**Cause:** Calling `abort()` on a `client.messages.stream()` stream, or aborting through the `signal` request option (an `AbortSignal`), makes the SDK throw `APIUserAbortError`. A check for `APIError` accepts that error although neither the network nor the API failed.

**Fix:** Test for `APIUserAbortError` before the general `APIError` case.

## An error slips past the `APIError` handler

**Symptom:** A non-streaming `client.messages.create()` call with `max_tokens` above 21,333 throws, and the `APIError` branch never runs.

**Cause:** The SDK refused the long request without sending it. Failures of the SDK itself are reported as `AnthropicError`, which is the parent of `APIError` and so falls outside that check.

**Fix:** Streaming the response is the recommended route, and lowering `max_tokens` to 21,333 or less also works. Setting any `timeout` value disables the long-request check too, but use that only when neither other option is possible.

## `_request_id` is missing from a streamed message

**Symptom:** You want the request ID for a report to Anthropic, but the message from `finalMessage()` has none.

**Cause:** The SDK places `_request_id` on the top-level returned object only. Nested objects lack it, as do messages assembled from a stream.

**Fix:** Read `request_id` on the stream, inside a `text` event handler or once the final message has resolved:

```typescript
const stream = client.messages.stream({
  max_tokens: 1024,
  messages: [{ role: "user", content: "Hello, Claude" }],
  model: "claude-opus-5-6"
});
await stream.finalMessage();
console.log(stream.request_id);
```